An empathetic, helpful, blame-free tone belongs in error messages, and a clear, patient, step-by-step one belongs in support or help docs, for instance "If you see this error, here's how to fix it." Writing that is formal, factual and newsworthy suits press releases, whereas confident, benefit-driven and specific copy suits sales collateral. All four pairings are recommendations from the tone-by-channel guide in the brand-review skill of Anthropic's Marketing plugin.